Web tools on self-hosted Claude Managed Agents, `web_search` and `web_fetch`, execute outside your sandboxes. The inference provider carries out every search and every fetch. Because the work doesn't happen inside a sandbox, the network rules configured for a sandbox have no bearing on these tools. Server-wide limits on what agents read come from settings such as `web_tools.allowed_domains` and `web_tools.blocked_domains`.